Rafael builds his company's web front end on Vercel and wants an "ask the researcher" feature behind it. The agent itself exists as a container image called `research-agent`, and he would rather not open an account with another provider just to run it.

Vercel Sandbox can host it. The Claude Agent SDK research agent from the Claude Cookbook's "Hosting your agent" notebook is written in Python and keeps its `hosting/Dockerfile`. Only the launch code differs:

```js
import { Sandbox } from "@vercel/sandbox";

const sbx = await Sandbox.create({ image: "research-agent", ports: [8000] });
await sbx.runCommand({ cmd: "./hosting/entrypoint.sh", args: ["serve"], detached: true });
```

The `ports: [8000]` option exposes the agent's port, and the detached `serve` command starts its HTTP server. Rafael gets a URL to call, and he mounts something at `/data` so that conversations persist.